**Comparing the tool families of the JupiterOne connector for Claude**

JupiterOne's listing in the Claude marketplace names 24 tools for its connector. Most of them fall into three families, which differ in size and in whether they include tools for creating or updating things.

| Family | Count | Tool names |
|---|---|---|
| Rules | 8 | `create-inline-question-rule`, `update-inline-question-rule`, `evaluate-rule`, `list-rules`, `get-rule-details`, `list-rule-evaluations`, `get-rule-evaluation-details`, `get-rule-evaluation-query-results` |
| Dashboards | 5 | `create-dashboard`, `create-dashboard-widget`, `update-dashboard`, `get-dashboards`, `get-dashboard-details` |
| Integrations | 5 | `get-integration-definitions`, `get-integration-instances`, `get-integration-events`, `get-integration-job`, `get-integration-jobs` |

Rules form the largest family. Its eight names include one create tool, one update tool and one evaluate tool, and the other five begin with `list-` or `get-`. Three of those five refer to rule evaluations.

The dashboard family has two create tools, one for a dashboard and one for a dashboard widget, along with a single update tool and two `get-` tools.

Integrations stand apart because all five names begin with `get-`. None of them is a create or update tool. Two of the names differ by one letter, `get-integration-job` and `get-integration-jobs`, and they are listed as separate tools.

Outside these families and the connector's query and alert tools, three more tools appear: `list-accounts`, `test-connection` and `get-raw-data-download-url`.